Sofia's team hosts its code on GitLab. While working in Claude Code she keeps flipping to the browser to see whether her merge request is still a draft, still waiting, or good to go.

Claude Code can show that state in the terminal. Version 2.1.234, released on August 17, 2026, added a GitLab merge request badge to the footer and the statusline. It reads MR !N, where N is the merge request's number, and it has draft, pending and green states.

Two conditions must be met. The repository needs a GitLab remote, and the glab CLI, GitLab's command-line tool, must be authenticated. If Sofia sees no badge, she checks those two things and runs `claude --version` to confirm she is on 2.1.234 or later.